**Q: My shell script around Anthropic's `ant` CLI does `cat` gymnastics on the way in and pipes through `jq` on the way out. Can it be tidier?**

Both halves are built into `ant`. For input, write `@path`, meaning an at sign followed by the file's path, and the CLI inlines that file's contents into the request. This works in two places: bodies passed on stdin and structured flag values. A file named `notes.txt` would be referenced as `@notes.txt`.

For output, pass `--transform` a GJSON path, an expression that selects fields from JSON. `ant` extracts those fields from the Claude API response itself, so the `jq` step can go. The expression must be written as a GJSON path.